**Q: When I put a spend cap on a group in Claude Enterprise, the members share that amount as one pool, don't they?**

They don't. When a hard spend cap is set for a group in Claude Enterprise, each member of the group gets the limit. Hard spend caps place ceilings on usage, and a group is one of three scopes available: a cap can also be set for the full organization or for individual users. Caps bind right away. Anthropic's August 2026 cost guide advises setting them once you know your usage baseline, since a sensible limit is hard to choose before you have seen a month of real usage.